**Reviewing a junior dev's first Claude tool tomorrow. What should my checklist for the definition cover?**

Give it three items, matching the three parts of defining a tool on Claude Platform:

1. **Schema.** Check that the tool's schema is specified.
2. **Description.** Check that the tool has an effective description.
3. **Invocation control.** Check how the developer controls when Claude calls the tool.

Two related topics may come up in the review. If the tool's inputs must comply with a JSON Schema, strict tool use is the feature that enforces that. If the code uses the Python SDK's tool runner, which is in beta on every model, tools are defined with the `@beta_tool` decorator using type hints and docstrings, so read those closely.